At a language-learning startup, Diego has lost track of the instructions his app sends to its model. They are written as strings in many files, and nobody has a full list or knows which wording is current.

The Langfuse plugin for Claude Code has a prompt migration skill for hardcoded prompts like these. Langfuse, the open-source LLM engineering platform, has a managed prompt system. The skill inventories the prompts in a codebase, which gives Diego the list he lacks, and moves them to Langfuse with versioning and labeling. Diego starts it by asking Claude in ordinary words:

"Migrate my hardcoded prompts to Langfuse"

After the move, his prompts are held in Langfuse's managed prompt system, versioned and labeled.